A two-model setup that ends up scoring below its own smaller model running solo at default effort has a known possible cause. In Anthropic's SWE-bench Pro measurements on earlier Claude models, one executor went from seeking advice on most tasks to seeking it on few when its effort was turned down, and the pairing's score dropped under that solo baseline. Putting the effort back is the remedy. The symptom is a collapsed consult rate, meaning the executor has mostly stopped calling the advisor tool, a beta feature.